If you have published an MCP connector to the Claude directory and are looking for a way to apply for a different label than the default **Community** one, you won't find one. The other label, **Verified**, is not something developers apply for, because no application for it exists. To learn how a listing comes to carry Verified, read the "Connector verification" guide from Anthropic.